**Q: Okay, the model in my MCP sampling call came back asking for tools. I'm a bit lost on what my server does from here. Is it one round and done?**

Not necessarily. In Model Context Protocol sampling, where a server obtains LLM output through the client with `sampling/createMessage`, tool use is a multi-turn loop. The server typically:

1. Executes the tool uses the LLM requested.
2. Sends a new sampling request with the tool results appended.
3. Receives the LLM's response, which might contain new tool uses.
4. Repeats as many times as needed.

Check every response for fresh `tool_use` blocks rather than assuming the second one is the answer. Sampling is deprecated as of protocol version `2026-07-28`, and existing implementations SHOULD migrate to integrating directly with LLM provider APIs.